**Our network team is slow to approve anything. If I want Claude Desktop to reach internal systems through a desktop extension, what firewall or VPN changes do I have to request?**

None for the extension itself. A desktop extension, which is an installable package that runs a Model Context Protocol (MCP) server locally on the user's machine, operates within your corporate network boundaries. It relies on the authenticated context that the user already has, so it doesn't require additional firewall rules or VPN configurations.

In practice, the MCP server sits on the employee's computer and works with that employee's existing access. That lets Claude Desktop connect to internal systems without your network team opening new paths for it.